**Valid values for `ConfigScope` in the TypeScript Agent SDK? I tried `"managed"` and the compiler rejected it.**

`ConfigScope` accepts exactly three strings, and `"managed"` is not among them:

```typescript
type ConfigScope = "local" | "user" | "project";
```

Your choices are `"local"`, `"user"` and `"project"`. The mix-up may come from a different type. `McpServerProvenance`, which records where an MCP server's definition came from, has a `source` string that can report a wider set of configuration scopes, including `managed`, `enterprise` and `dynamic`. Those extra values are not members of `ConfigScope`, so anything typed as `ConfigScope` has to be one of the three strings shown above.